An associate at a family office spends part of each week pulling figures on the firm's private fund holdings. The numbers live in Chronograph, but she drafts her notes and works through questions in Claude, and she wants to reach the data from there.

Chronograph is listed in the Claude marketplace as a connector, an add-on that links Claude to an outside service. The listing describes its purpose in one line: "Interact with your Chronograph data directly in Claude". It suits her job because the connector is designed for private investment workflows, and it provides programmatic access to portfolio analytics and reporting data.

To set it up, she opens the listing at https://claude.com/marketplace/plugins/chronograph and selects "Add to Claude", which opens in a new tab.